**Q: No video from Zoom RTMS at 25 fps. A colleague says anything faster than 5 fps needs H.264. True?**

Your colleague is right. The RTMS troubleshooting guide in the partner-built Zoom Plugin for Claude says a frame rate above 5 fps requires H.264, which is `codec: 7`:

```javascript
video: {
  codec: 7,        // H.264
  resolution: 2,   // HD
  fps: 25          // > 5 requires H.264
}
```

The wrong codec for the frame rate is one of four listed causes of missing video data. The others are a wrong `media_type` bitmask, which must include VIDEO (2), no video being enabled, and individual video mode being enabled without a participant subscription having been sent.